An amateur observatory stacks telescope exposures in a background job that its assistant starts. By the time stacking ends, several chat messages have gone by, and the volunteer coder wonders how to say which request the output answers, and whether the job worked.

Claude Managed Agents (beta header `managed-agents-2026-04-01`) handles both with fields on the `user.custom_tool_result` event. `custom_tool_use_id` holds the `id` of the `agent.custom_tool_use` event that asked for the tool, so the program should pass `event.id` along to the background job. `is_error` is a boolean: `False` for success and `True` for failure. A failed stack is reported this way in Python:

```python
client.beta.sessions.events.send(
    session_id,
    events=[
        {
            "type": "user.custom_tool_result",
            "custom_tool_use_id": call_id,  # event.id from agent.custom_tool_use
            "content": [{"type": "text", "text": "Stacking failed: no frames found"}],
            "is_error": True,
        },
    ],
)
```